**`Grep` tool input in a Claude Code PreToolUse hook**

`Grep` searches file contents with regular expressions. A Claude Code PreToolUse hook, which runs before a tool call, receives these `tool_input` fields: `pattern` (the regular expression), optional `path` (a file or directory to search), optional `glob` (a pattern that filters files), `output_mode`, and the booleans `-i` (case-insensitive search) and `multiline` (multiline matching). `output_mode` accepts `"content"`, `"files_with_matches"`, or `"count"`, and defaults to `"files_with_matches"`.

```json
{
  "hook_event_name": "PreToolUse",
  "tool_name": "Grep",
  "tool_input": {
    "pattern": "TODO.*fix",
    "path": "/path/to/dir",
    "glob": "*.ts",
    "output_mode": "content",
    "-i": true,
    "multiline": false
  },
  ...
}
```